The `.env` file is where `ANTHROPIC_BASE_URL`, `ANTHROPIC_API_KEY` and `ANTHROPIC_AUTH_TOKEN` belong when a Docker Compose install of self-hosted Claude Managed Agents calls a model gateway under the default provider. Don't set them in your shell. Values in the shell override those in `.env`, so put an `env -u` prefix in front of each `docker compose` command:

```bash
env -u ANTHROPIC_BASE_URL -u ANTHROPIC_API_KEY -u ANTHROPIC_AUTH_TOKEN docker compose up -d
```